`--subject` on `az identity federated-credential create` names the one Kubernetes service account that a managed identity's federated credential trusts, in the form `system:serviceaccount:<namespace>:<service-account>`. In Entra Workload Identity on AKS for the Claude API, `--issuer` is the cluster's OIDC issuer URL. The `--audience` value, `api://AzureADTokenExchange`, is Microsoft Entra's fixed audience for incoming Kubernetes service account tokens and has no relation to the Claude API audience app registration.

```bash
az identity federated-credential create \
  --resource-group <RESOURCE_GROUP> \
  --identity-name claude-inference-identity \
  --name claude-inference-aks \
  --issuer "$AKS_OIDC_ISSUER" \
  --subject system:serviceaccount:inference:claude-inference \
  --audience api://AzureADTokenExchange
```